**I've built plenty of webhook receivers, and I normally return a 503 when overloaded so the sender backs off and redelivers. Does Anthropic do that for Inference hooks?**

No. For Inference hooks, the Claude Enterprise feature in which your AI security server returns allow or deny verdicts, Anthropic retries in one situation only: the connection attempt failed. It then waits 100ms and tries exactly one more time.

As soon as your server has responded, the exchange is finished and is never retried. Your 503 would count as a webhook failure, and the organization's failure handling setting would decide whether the request is blocked or proceeds uninspected.

The single retry gets no fresh clock, since it shares the original timeout budget. It also arrives with the same `webhook-id` and the same signature, so you can deduplicate on `webhook-id`.